Hana, the only infrastructure engineer at an education startup, keeps a hand-written translation layer in her LLM gateway. It rewrites Claude Code's Anthropic Messages requests into something Google Cloud's Agent Platform, formerly Vertex AI, will accept, and she wants to stop maintaining it.

She can. A gateway whose upstream is Amazon Bedrock or Google Cloud's Agent Platform can avoid that bridging by exposing the provider's own format to Claude Code clients instead of Anthropic Messages. Claude Code then sends only the capabilities those providers accept.

For Agent Platform, Hana's gateway serves `:rawPredict` and `:streamRawPredict`, with `count-tokens:rawPredict` optional, and developers set `CLAUDE_CODE_USE_VERTEX=1` with `ANTHROPIC_VERTEX_BASE_URL` pointing at it. With a Bedrock upstream, the equivalent is the InvokeModel format, selected by `CLAUDE_CODE_USE_BEDROCK=1` with `ANTHROPIC_BEDROCK_BASE_URL`.